**Got `unsupported_content_type` back from a fetch. Which formats work, and is that list fixed enough to hard-code?**

The code means that the Claude API's web fetch tool doesn't support the type of content at that URL. Text, HTML, and PDF are supported.

Avoid treating that list as permanent. The supported set can expand without notice, so a format that is rejected today may be fetched later. For the same reason, `unsupported_content_type` should not serve as your mechanism for keeping other file types out.

A fetch can already return content outside those three formats, such as a ZIP file. When the API estimates that such content won't fit in the remaining context window, the result can be a `content_too_large` error, a check that doesn't apply to fetches from dynamic filtering (where Claude runs code to filter fetched content).